**Q: How does my app actually talk to an agent in Claude Managed Agents, and how do results come back?**

Communication happens through events. Claude Managed Agents (beta) uses that term for the messages exchanged between your application and the agent, which include user turns, tool results and status updates.

Once you have started a session (a running agent instance in an environment), your application sends user messages as events. Claude then runs tools autonomously, and results stream back to you through server-sent events (SSE). For example, a request to fix a failing test goes in as a user event, and your application follows the work by reading the SSE stream.